**With file checks on, Inference hooks shows my server every upload, so I can use the frames as a complete record, right?**

No, some files never produce a file frame, the request Anthropic sends your AI security server about an upload. There are three cases to know:

- Anthropic can refuse a file without calling you, for example one that exceeds your size limit.
- Anthropic can let a file through without calling you, for example one that no file check covers.
- When Anthropic must send the content but can't read the file, no frame goes out, and your **Failure handling** setting determines what happens to it.

A missing frame therefore tells you neither that a file was blocked nor that it was allowed. File checks are in beta, and Inference hooks are available only to Claude Enterprise organizations.